Suppose the Verification Portal asks whether your organization handles protected health information (PHI), and your company has a Business Associate Agreement (BAA) with Anthropic as well as Legacy Zero Data Retention (ZDR). In that situation, don't confirm that the existing organization is PHI-free, and don't ask your Anthropic account team to record it that way either. The path for such a company on Claude Platform on AWS is to use the Enterprise Frontier Safeguards (EFS) beta in a new organization.